After months of prototyping, a robotics lab's administrator has lost track of the containers of remembered information that students created for their assistants. He wants a Go command that shows what exists and removes the one a student names.

Two beta methods on `client.Beta.Bedrock.MemoryStores` in the Anthropic Go SDK (anthropic-sdk-go) do this. `List` calls GET /v1/memory_stores and takes a context and params. `Delete` calls DELETE /v1/memory_stores/{memory_store_id} and takes a context, the memory store ID and a body.

```go
// params: anthropic.BetaBedrockMemoryStoreListParams
// body:   anthropic.BetaBedrockMemoryStoreDeleteParams
stores, err := client.Beta.Bedrock.MemoryStores.List(ctx, params)
deleted, err := client.Beta.Bedrock.MemoryStores.Delete(ctx, memoryStoreID, body)
```

Neither call returns the `anthropic.BetaManagedAgentsBedrockMemoryStore` type that `Get` does. `List` returns `*pagination.PageCursor[anthropic.BetaManagedAgentsBedrockMemoryStoreListItem]`, and `Delete` returns `*anthropic.BetaManagedAgentsDeletedMemoryStore`, a name without `Bedrock` in it.